Printers in a 3D-printing shop come and go during the day. When the resin machine is switched on, the shop's Claude Opus 5.6 assistant should gain a `queue_resin_job` tool, and when it goes down for cleaning, the tool should vanish. The developer is eyeing tool search.

Tool search is for discovery: Claude picks what it needs out of a large library by itself. Here the application knows what changed, which calls for mid-conversation tool changes (beta), built for control over mode switches, newly available resources and revoked capabilities. Under header `inline-tools-2026-09-15` or `mid-conversation-tool-changes-2026-07-01`, the app appends a system message, and the cached prompt prefix survives:

```python
{"role": "system", "content": [
    {"type": "tool_addition", "tool": {"type": "tool_reference", "name": "queue_resin_job"}},
]}
```

A tool added by reference must already be in `tools[]`, with `"defer_loading": True` if it starts hidden. `tool_removal` withdraws it. Claude Sonnet 5 lacks the feature.